**`ANTHROPIC_BASE_URL`, `ANTHROPIC_API_KEY`, `ANTHROPIC_AUTH_TOKEN` under Docker Compose**

These three environment variables travel from the terminal into a self-hosted Claude Managed Agents server when Docker Compose commands are run there. The server then applies their values to its model calls. During an upgrade, clear all three in the terminal that you use for Compose:

```bash
unset ANTHROPIC_BASE_URL ANTHROPIC_API_KEY ANTHROPIC_AUTH_TOKEN
```